Someone who wants to handle the reviews, posts and profile of a Google Business Profile while working in Claude can find a plugin for that purpose in the Claude marketplace on claude.com. Those three areas, reviews, posts and profiles, are the ones its listing says it covers. The plugin comes from Markifact and appears in the marketplace under the name Google Business Profile by Markifact.